Eleven shell commands (mkdir, cp, mv, cat, test, ls, wc, cmp, grep, printf, echo) and one script, `scripts/ledger.py` run with python3 or python, make up the Bash entries allowed to a Claude Code mathematics skill. Two entries look like this:

```
Bash(python3 ${CLAUDE_SKILL_DIR}/scripts/ledger.py *)
Bash(mkdir *)
```

Read, Write, Edit, Glob, Grep and Agent are also allowed, while WebSearch, WebFetch and AskUserQuestion are disallowed and `disable-model-invocation: true` is set. These settings form the frontmatter of `siege`, a skill in the math-proof plugin.